**Q: I just installed the Engineering plugin from Anthropic's knowledge-work-plugins repo. How do I start a debugging session, and what do I type after the command?**

Type the slash command followed by your problem. The usage line of the plugin's debug skill is:

```
/debug $ARGUMENTS
```

`$ARGUMENTS` stands for the text you supply, and the skill's argument hint says what belongs there:

```
argument-hint: "<error message or problem description>"
```

So you can pass either the error message itself or a description of what is going wrong. If you use an error message, give the exact text instead of a paraphrase. From there the skill runs its four steps: reproduce, isolate, diagnose, and fix.